The Go SDK for the Claude API is Anthropic's client library for applications written in Go, and it requires Go 1.25+. Two Go conventions shape how it is used. Cancellation is context-based, so request methods such as `client.Messages.New` take a context as their first argument. Configuration uses functional options, which are values passed to a function such as `anthropic.NewClient`:

```go
client := anthropic.NewClient(
	option.WithAPIKey("my-anthropic-api-key"),
)
```

Here `option.WithAPIKey` is the functional option, and it sets the API key on the client.